# Recipe: a tool call log for reviewing Inference hooks rules (Python)

Rules on an Inference hooks AI security server (Claude Enterprise only) drift out of date, because the protocol doesn't define the values a given tool arrives with. A tool's `tool_name`, `input` fields, and `tool_info` values can differ by Claude product and by conversation, and can change later. Logging what you receive lets you check rules against real traffic.

```python
def log_rows(frame):
    for block in frame["messages"][-1]["content"]:
        if block["type"] == "tool_use":
            yield {
                "request_id": frame["request_id"],
                "session_id": frame.get("session_id"),
                "tool_name": block.get("tool_name"),
                "tool_info": block["tool_info"],
            }
```

A tool on an MCP server supplies a block like this:

```json
{"type": "tool_use", "id": "toolu_01GhIjKlMnOpQrStUvWxYzAb", "tool_name": "crm_search",
 "input": {"query": "accounts renewing in Q4"},
 "tool_info": {"type": "third_party", "toolset_name": "crm",
               "origin": "https://mcp.crm.example.com", "verified_origin": true}}
```

**Joining rows.** Where `session_id` is set, a tool call frame and its prompt frame share it. Don't join on `request_id`: the tool call frame gets its own, and both are opaque.

**Why there is no result column.** Tool call frames carry arguments. A result becomes visible only once it is sent back to Claude in a later prompt frame, normally inside a `tool_result` block, and some are replaced by a placeholder or left out. Claude Code and Cowork can deliver a result in a `text` block of a `user` message when it arrives while Claude works on something else.

**What to ask at each regular review.**

- Which names matched no rule, and did they receive the default verdict you chose?
- Does any deny rule need several values to match? One differing or missing value lets the call through, so deny on any single match.
- Does the sensitive-content scan still cover all of `input`?